**Do I move the repeated instruction down on every new call?**

No, it stays where you first put it. Suppose a `claude-opus-5-6` conversation was compacted by the Claude API, a beta feature under `compact-2026-09-04`, and the next call repeated an instruction right behind the user's message. The calls that follow keep that prefix intact and append to it:

```text
compaction block      (unchanged)
kept turns, if any    (unchanged)
user message          (unchanged)
role: "system" entry  (unchanged)
new turns             (appended here)
```

The entry being preserved in place is the restating `role: "system"` message, and the same handling applies when it carries an effort level or a tool change.